**Sign-in to Microsoft 365 from Claude keeps failing, and my account type looks correct. Is there a quick fix I can try myself without involving IT?**

Your browser is worth ruling out. One of the standard checks for a failed sign-in to Claude's Microsoft 365 connector is to try a different browser. Alternatively, stay in the same browser, clear its cookies and cache, and sign in again.

If neither helps, go through the other checks. Confirm that you chose the matching option, **Personal account** or **Work or school account**. With a work or school account, also confirm that your Microsoft 365 license is active and review your organization's third-party app policies.